Suppose a shell command in your Claude Code session modifies a file that Claude never touched with its file editing tools, and you then restore code to an earlier point. That file keeps its modified contents. Checkpoints, which are Claude Code's restore points for edited files, don't track a file when Bash commands were the only thing that changed it, so `/rewind` has nothing to put back. Git or another version control system is the way to revert it.